A new backend engineer named Tomás joins a logistics startup whose team signs in to Claude Code through Anthropic Console accounts. His login completes, yet every prompt he sends fails with `API Error: 403 Request not allowed`, while his teammates work normally.

For an Anthropic Console user, the thing to confirm after this error is the role on the account. Claude Code users signing in through the Console need either the "Claude Code" role or the "Developer" role. Admins assign these roles on the Console's Members page at platform.claude.com/settings/members. Tomás should ask his Console admin to open that page, look at his entry, and give him one of the two roles if he holds neither.